`client.messages().create(...)` in the Anthropic Java SDK accepts a `MessageCreateParams` instance, sends it to the Claude API and returns a `Message`:

```java
Message message = client.messages().create(params);
```

In this line, `client` is an `AnthropicClient` and `params` is a `MessageCreateParams` built beforehand. The method illustrates the general convention of the SDK: each request is described by an instance of some `Params` class, that instance goes to the matching client method, and the API's reply is deserialized into an instance of a Java class.